A crossword-clue generator has one utility function that handles the unparsed HTTP reply from Claude instead of the finished message object. After the author installs `anthropic` Python SDK 1.x, the type checker flags that function's annotation and the import above it.

The class named there, `LegacyAPIResponse`, was removed in 1.x. Every annotation or import that mentions `LegacyAPIResponse` or `_legacy_response` has to change. The raw-response call sites, which go through `with_raw_response`, need a review in the same pass.

```bash
rg -n -F -e 'LegacyAPIResponse' -e '_legacy_response' -e 'with_raw_response'
```

Hits on the first two strings refer to the removed class, while hits on the third locate the raw-response calls. Output from `pyright` or `mypy` makes a good cross-check, since a type checker flags nearly all required edits once 1.x is installed. The SDK repository's migration guide is the authoritative change list.